At a language school, the person who runs student outreach has a set of materials that worked well for the autumn intake. For winter enrollment he wants copies to edit, so that nothing has to be rebuilt from scratch.

Copying is well represented in Pushwoosh ManyMoney, a plugin listed in the Claude marketplace that links an AI client to a Pushwoosh project. Its cloning tools include these six:

- `clone_email_template`
- `clone_filter`
- `clone_journeys`
- `clone_line_preset`
- `clone_push_preset`
- `clone_rich_media`

The names show what each one duplicates: email templates, filters, journeys, line presets, push presets and rich media. For his winter campaign, `clone_email_template`, `clone_push_preset` and `clone_journeys` match the pieces he wants to reuse, and he would request the copies with natural-language prompts.